A business owner who asks outright for a sales brief is meant to get the brief, not a redirection to some other skill. Although Anthropic's Small Business plugin includes a router that picks skills from plain-English requests, this particular request has its own handling: Claude is told to run the analysis, hand back the 30-day brief and not route the owner anywhere else. That instruction is the direct invocation rule of the plugin's content-strategy skill.